# Code review: porting a rate-limit script to Claude Platform on AWS

A script calls Set Workspace Rate Limits, the beta organization endpoint that changes a workspace's rate-limit overrides. The pull request is meant to move it to Claude Platform on AWS, but it still contains this call:

```bash
curl https://api.anthropic.com/v1/organizations/workspaces/$WORKSPACE_ID/rate_limits/$RATE_LIMIT_ID \
    -H 'Content-Type: application/json' \
    -H 'anthropic-version: 2026-10-21' \
    -H "Authorization: Bearer $ANTHROPIC_API_KEY" \
    -d '{"limits": [{"type": "fast_itpmca", "value": 0}]}'
```

**Comment 1: host and authentication.** This form is correct for the Claude API, where a Bearer API key authenticates the call and `anthropic-version` is an optional header. Claude Platform on AWS uses a regional host and SigV4 request signing in place of the Bearer key. Please switch to:

```bash
curl https://aws-external-anthropic.$AWS_REGION.api.aws/v1/organizations/workspaces/$WORKSPACE_ID/rate_limits/$RATE_LIMIT_ID \
    -H 'Content-Type: application/json' \
    -H 'anthropic-version: 2026-10-21' \
    --aws-sigv4 "aws:amz:$AWS_REGION:aws-external-anthropic" \
    --user "$AWS_ACCESS_KEY_ID:$AWS_SECRET_ACCESS_KEY" \
    -H "x-amz-security-token: $AWS_SESSION_TOKEN" \
    -H "anthropic-workspace-id: $ANTHROPIC_AWS_WORKSPACE_ID" \
    -d '{"limits": [{"type": "fast_itpmca", "value": 0}]}'
```

**Comment 2: body size.** The description says the body will later be generated from a settings table. `limits` holds `BetaWorkspaceRateLimitUpdateValue` objects, each a `type` with a `value`, and its length must be between 1 and 16. Skip the call when there is nothing to change, because an empty array falls below the minimum, and check that a generated array never exceeds 16 items.

**Comment 3: error handling.** The script ignores the response body on failure. Besides the general HTTP errors, this endpoint can answer with status 403 and the code `sandbox_egress_restricted`. That code is the value of `error.details.error_code`, so print that field when the request fails.